Why does the list stop at 20? Priya, who builds tutoring tools at an education startup, knows that her Claude Managed Agents agent on Amazon Bedrock has been revised about 60 times, yet her request for its history brings back only 20 entries.

She is seeing the default page size of the beta List Agent Versions endpoint for Amazon Bedrock. The optional `limit` query parameter, a number in int32 format, sets the maximum results per page. It defaults to 20, and the largest allowed value is 100.

```
GET /anthropic/v1/agents/{agent_id}/versions?limit=100
```

With `limit=100`, Priya allows up to 100 versions on one page. An agent with more than 100 versions still needs further requests, which use the cursor that the response returns in `next_page`.